A workspace administrator at a logistics firm wants an alert whenever a team gains the right to edit the shared route-planning artifact. Her script fires on every sharing change, even when someone only opened the artifact to more readers, because the same editing group is listed each time.

The script reads the Claude API's compliance activity feed, `GET /v1/compliance/activities`. On a `claude_artifact_sharing_updated` activity, `write_group_ids` lists the admin-managed groups (`rbac_group_…` identifiers) whose members hold edit access after the change. Like `read_group_ids`, its view-access counterpart, it reflects the standing grants and not only the grants that changed, and it is empty when no group has edit access. To spot a new grant, she compares it with `previous_write_group_ids`, here on one activity parsed in Python:

```python
added = set(activity.get("write_group_ids", [])) - set(
    activity.get("previous_write_group_ids", [])
)
```